**I have the ID of one chat. Which Compliance API call shows what was said in it?**

Use Get chat messages, putting the chat's ID in the path where `{claude_chat_id}` appears:

```
GET /v1/compliance/apps/chats/{claude_chat_id}/messages
```

This endpoint of Anthropic's Compliance API retrieves two things for that specific chat: its message history and its file metadata. File metadata is information about a file, as distinct from the file's contents. Downloading the binary content of a file referenced in the messages is handled by a separate endpoint, `GET /v1/compliance/apps/chats/files/{claude_file_id}/content`.